"User Management (Create/List/Update)", an example doc in the rest-api skill of the partner-built Zoom plugin for Claude, includes a short list of pitfalls, and one of them concerns scopes. It warns: "Admin-only scopes needed for many user operations." The warning says many operations rather than all of them, and the doc does not name the individual scopes. The plugin is kept in Anthropic's knowledge-work-plugins GitHub repository.